An esports tournament platform wants key and storage failures to open a ticket automatically, the way its other incidents do. It offers Enterprise Frontier Safeguards (EFS) to leagues, and today someone copies Anthropic's failure emails into the tracker by hand.

On Claude Platform, the platform can subscribe to two further kinds of event: encryption key events and customer-owned storage events. These add to the email that Anthropic usually sends the platform's organization when a key is revoked or disabled or a bucket fails its daily check. That email shouldn't be the only signal.

The ticket doesn't need a league-specific repair procedure. A customer's failed key is recovered like any failed key, and a failed bucket like any failed bucket. The platform tells the league that holds the key or bucket, and the league fixes it in its cloud account.